**Q: I'd like an append-only writer for a memory store, meaning it can add memories but never remove anything. Which IAM action on Claude Platform on AWS gives me that?**

No action draws that line. Adding a memory to a Claude Managed Agents memory store requires `UpdateMemoryStore`, and that single AWS IAM action authorizes all of these routes:

```text
POST   /v1/memory_stores/{id}
POST   /v1/memory_stores/{id}/memories
POST   /v1/memory_stores/{id}/memories/{id}
DELETE /v1/memory_stores/{id}/memories/{id}
POST   /v1/memory_stores/{id}/memory_versions/{id}/redact
```

Any principal that can write memories can therefore also delete them, redact memory versions and update the store. Withholding `DeleteMemoryStore` doesn't change this, because that action covers only `DELETE /v1/memory_stores/{id}`, the removal of the store itself.